Three developers on one team have different complaints. Kenji's data pipeline is speed-critical and he cannot find what slows it down. Amara works mostly on interface components and wants them checked for accessibility. Luis knows his module has too few tests.

Each complaint corresponds to a subagent in the claude-automation-recommender skill, which belongs to the claude-code-setup plugin for Claude Code. Subagents are specialized reviewers or analyzers that run in parallel. For performance-critical code, the skill recommends performance-analyzer, whose job is bottleneck detection. For a frontend-heavy codebase, it recommends ui-reviewer, which performs accessibility review. For a project that needs more tests, it recommends test-writer, which handles test generation.

So Kenji would be pointed to performance-analyzer, Amara to ui-reviewer and Luis to test-writer. The skill names these as recommendations and does not create or modify any files.